A city bus-route helper built on Claude has a new prompt version that has not yet been run on some rider questions. The developer considers dropping the results entry from those questions until the runs finish.

Under the hillclimb state schema v2, which governs the `state.json` an adapter writes for the `report.html` renderer, every test case is an `Example` with three required fields: a string `id`, a string `prompt` and `results`. That last field maps each variant id to an array of `RepResult` objects, one per attempt. The map must be present, but a given variant's array may be empty, which covers the unfinished runs:

```json
{
  "id": "route-031",
  "prompt": "Which bus gets me from the library to the ferry?",
  "results": {
    "baseline": [{ "scores": { "correct": 1 } }],
    "v1": []
  }
}
```